**Controlling the inference profile prefix in Claude Code terminal sessions on Amazon Bedrock**

To decide which prefix Claude Code terminal sessions use on the Amazon Bedrock Invoke API, pin a model ID:

```bash
export ANTHROPIC_DEFAULT_OPUS_MODEL='us.anthropic.claude-opus-4-8'
```

Requests can otherwise leave the regional prefix. That happens, for example, when startup checks time out under a prefix other than EU or Asia Pacific, when a later version is chosen by its Anthropic model ID, or when Opus 5.5 and 5.6 (or Sonnet 4.5 and 5.6) have no regional listing in the account. The destination in those cases is a `global.` inference profile.